**Where chaining workflows add the most value**

Chaining workflows, which split a large task for Claude into smaller sequential subtasks, can look obvious at first, yet they are among the most useful patterns for building with the Claude API. Their value is greatest in two situations: complex tasks, and long prompts that Claude struggles to handle consistently. In both cases, the chain replaces one demanding request with several focused requests that build on each other.